**The intake form as saved state in Chain 1**

The intake form in Anthropic's claude-for-manufacturing plugin is itself the state of a paused inquiry between sessions. Chain 1, the RFQ-to-quote chain, waits days for a customer, so the form is saved on the private Open work page under this name pattern:

```
inquiries/<customer-slug>-<rfq_reference>.intake.txt
```

It is never saved in the workspace or in the export folder.